**Q: I'm after a black-and-white flow field. The algorithmic-art skill will still make Claude add color pickers, won't it, because they're always part of the sidebar?**

They aren't always part of it. The algorithmic-art skill in the anthropics/skills repository marks the sidebar's Colors section as optional and variable. Claude is told to add color pickers if users should control the palette, and to skip the section in two cases: when the art uses fixed colors and when the art is monochrome. A monochrome flow field falls under the second case, so no color controls are needed. The skill leaves the decision to the art's needs.